**`mcpServers` for agent team teammates**

The `mcpServers` field of a subagent definition is applied to a Claude Code agent team teammate only in split-pane mode, where the teammate has its own pane. Claude Code follows the rules for that field, which also cover a session started with `--agent`. An in-process teammate ignores `mcpServers` and loads MCP (Model Context Protocol) servers from your project and user settings. Agent teams are experimental and must be enabled with `CLAUDE_CODE_EXPERIMENTAL_AGENT_TEAMS=1`.